**Feature spec: a labelled live view for long analyses with Claude Opus 5.6 (Python SDK)**

*User story.* An analyst requests a long analysis and watches it appear in a terminal, with a heading above each part of the reply.

*Requirement 1: the request streams.* Long analyses need a large `max_tokens`. The Claude API Python SDK raises `ValueError` for a non-streaming request that it estimates will exceed roughly 10 minutes, because idle connections drop. Using `messages.stream()` or passing `stream=True` avoids this guard. Explicitly overriding `timeout` also suppresses it, but would not provide a live view.

*Requirement 2: headings follow content blocks.* A content block is one piece of the reply. `content_block_start` announces it, a `content_block_delta` arrives for each token or chunk, and `content_block_stop` marks it complete. Headings print on the start event and content prints on the deltas.

*Requirement 3: output shows at once.* Every print of streamed content uses `flush=True`.

```python
with client.messages.stream(
    model="claude-opus-5-6",
    max_tokens=64000,
    thinking={"type": "adaptive", "display": "summarized"},
    messages=[{"role": "user", "content": "Analyze this pricing plan"}]
) as stream:
    for event in stream:
        if event.type == "content_block_start":
            if event.content_block.type == "thinking":
                print("\n[Thinking...]")
            elif event.content_block.type == "text":
                print("\n[Response:]")
        elif event.type == "content_block_delta":
            if event.delta.type == "thinking_delta":
                print(event.delta.thinking, end="", flush=True)
            elif event.delta.type == "text_delta":
                print(event.delta.text, end="", flush=True)
```

*Known behavior.* On Claude Opus 5.6 the thinking text is empty by default, which is why `"display": "summarized"` is set. On this model a summary arrives only when its thinking block finishes.